A theater ticketing team pipes organization-wide Claude Platform notifications into its on-call tool. The developer is planning maintenance that could make the company's encryption key unusable for a while, and asks what will happen to those notifications.

The notifications are organization webhooks (beta). Under customer-managed encryption keys (CMEK), their coverage depends on the Default Workspace. If that workspace uses a key, the key encrypts three fields of each endpoint: the name, the description, and the signing secret. Every other field, including endpoint URLs and event types, is encrypted with Anthropic's key.

Organization webhooks stay available on the Claude API under CMEK. The risk lies in the maintenance window: while Anthropic can't use the Default Workspace's key, endpoints that depend on the key lose their events. The team should treat that window as a gap in notifications.